All outbound traffic at a crop-insurance startup passes through an in-house proxy that stamps credentials onto each call. The team holds one Claude API key scoped to the whole organization, so an engineer configured the proxy to add the workspace ID to everything bound for Anthropic. The claim-summary requests work, but the team's Admin API requests are being refused.

The blanket rule is the cause. With an organization-wide key, the `anthropic-workspace-id` header (value `wrkspc_...`) is required on Claude API requests such as Messages API calls, yet Admin API requests refuse that same header. The proxy needs two rules instead of one:

- For Admin API requests, send no `anthropic-workspace-id` header.
- For other requests made with the organization-wide key, add `anthropic-workspace-id: wrkspc_...`.

Removing the header everywhere would only move the problem, since the claim summaries still require it.